A student contributor has written a new convenience function for Anthropic's Rust client library, along with five sample programs showing it off. His change also adds an optional switch that users turn on at build time. He asks what to keep.

The CLAUDE.md of anthropics/anthropic-sdk-rust says examples are few and short, about one for each helper, where a helper is hand-written code that adds methods to a generated type. So he trims his five programs to about one. That example opens with a single `//!` sentence, followed by the command that runs it, and it needs an entry in `Cargo.toml`.

His build-time switch is a cargo feature, and every new cargo feature gets a row in `src/lib.md`, so he adds one there as well.